**Example values from List Bundle Credentials**

List Bundle Credentials, the Claude API's beta endpoint for a Claude Tag Bundle's credentials, has an example response whose credential has the `type` `"bundle_credential"` and an `id` that begins with `apc_`. It lists one allowed host and one path prefix, its `read_only` is false, and its `last_used_at` is null. This excerpt leaves out the other fields:

```json
{
  "id": "apc_01SvpyRQK3nN6eH9uhRA7n1q",
  "allowed_hosts": ["api.example.com"],
  "last_used_at": null,
  "path_prefixes": ["/api/v1/"],
  "read_only": false,
  "type": "bundle_credential"
}
```